**`additionalMarketplaces` and `allowedMarketplaces` in Claude Code settings**

`additionalMarketplaces` and `allowedMarketplaces` are alternative names for two plugin marketplace settings in Claude Code. `additionalMarketplaces` is an alias for `extraKnownMarketplaces`, and `allowedMarketplaces` is an alias for `strictKnownMarketplaces`. Claude Code began accepting both aliases in version 2.1.232, released on August 13, 2026, as friendlier spellings of those settings.